The codebase-context skill in the Glean plugin for Claude gathers architectural context about an internal system. It draws that context from code and documentation across the organization. The skill is meant for requests to understand a system's architecture, to find the system's repos (its code repositories), or to get an overview of it.